**Questions from mod and hook authors about Claude Code 2.1.326**

*What new layout options does a mod have?*
A mod for Claude Code, Anthropic's agentic coding tool, can use `Box` and `Text`. Version 2.1.326 added `overflowX="scroll"` on `Box`. On `Text`, it added `maxLines` and `wrap="clip"`.

*Why do edits in my mods folder ask for permission more than before?*
The release changed edits in a session's mods folder to ask more often. It also changed sandboxed commands to write to fewer folders.

*Every single edit asks. What is the fix?*
Look in the mods folder for a link to an unreadable or network path, and remove any such link.

*Several hooks answer the same tool call. What happens to my rewrite?*
A PreToolUse hook can supply `updatedInput` to rewrite a tool call's input. Version 2.1.326 improved how that value is kept when more than one hook answers, so the rewrite now runs in more cases.

*My PreToolUse hook exited 127. Did its check run?*
It may not have, and the error message now says so.

*How do hook problems look in the transcript?*
Failures are now red instead of grey. Yellow marks a hook that stops Claude. The reason is printed underneath failures, blocks and timeouts.

*Is changing settings lighter on context?*
In the terminal, `/update-config` now takes about 13,000 tokens of context, down from 93,000. If a settings edit is rejected, only the changed settings are quoted.